**Swapping in `AnthropicGoogleCloud` for `anthropic.Anthropic()`**

`AnthropicGoogleCloud()` takes the place of `anthropic.Anthropic()` when a Python sample written for the Claude API runs on Claude Models on Google Cloud (Anthropic managed). Replace the import and the constructor:

```python
# Claude API
import anthropic
client = anthropic.Anthropic()

# Claude Models on Google Cloud (Anthropic managed)
from anthropic import AnthropicGoogleCloud
client = AnthropicGoogleCloud()
```

The model ID stays as written, because the service uses the same model IDs as the Claude API. A sample that relies on a feature the service doesn't support won't run, so check the list of unsupported features first.